Both MCP tunnel images in Claude Enterprise, `tunnel-gateway` and `tunnel-client`, need your forward proxy's CA certificate in one case: the install uses a setup token, and the proxy intercepts TLS with no exemption for the tunnel client. If you bring your own certificates and have no setup token, the build shrinks to `tunnel-client`, and `tunnel-gateway` needs no added CA. These two outcomes apply to the inspection choice named "Inspect all connections".